**Q: Claude Mythos 5.2 came out in November 2026, so does it know about events from that autumn?**

Don't count on it. A release date is not a knowledge date. Claude Mythos 5.2 has a training data cutoff of June 2026, and its reliable knowledge cutoff is also June 2026. The reliable knowledge cutoff is the date through which a model's knowledge is most extensive and reliable.

Claude Fable 5.2 and Claude Haiku 5.5 share the June 2026 reliable knowledge cutoff. Two models in the lineup reach later: Claude Opus 5.6 and Claude Sonnet 5.6 both have a reliable knowledge cutoff of October 2026, four months past that of Claude Mythos 5.2.